The `anthropic_skill` resource in the Anthropic Terraform provider (beta) publishes a folder of files as a skill, and each `file` block sets `path` plus exactly one of `source` or `content`. The choice decides what Terraform state records. With `source`, the path of a file on disk, state stores only the file's hash. With `content`, text written in the configuration, state stores that text in plain text.

```hcl
file {
  path   = "my-skill/SKILL.md"
  source = "my-skill/SKILL.md"
}
```